In a fleet that includes Windows workstations, a Claude Code launcher rollout leaves those workstations uncovered. Nothing fails visibly: Claude Code continues to work, its processes start without the launcher, and a debug log warning is the sole trace. The reason is that a launcher must replace itself with Claude Code by calling `exec`, and Windows has no support for that. Rollout plans should therefore list Windows machines as unwrapped whenever the policy applies to them, even if they have received a value for `CLAUDE_CODE_PROCESS_WRAPPER`.